**`http://127.0.0.1:8400` for workers beside the quickstart stack**

`http://127.0.0.1:8400` is the address of a self-hosted Claude Managed Agents server for workers that run on the same machine as the quickstart stack. It's the value to give `-base-url` in `cma-server-admin bootstrap`, the admin CLI command that creates an environment and its key, when server and workers share a host. The value applies only to that arrangement. A worker on any other machine uses a different one: the `https` address of the TLS proxy that you put in front of the server.